**Change ticket: remove `read` from the archive worker (Claude Managed Agents, beta)**

**Reason for the change.** The archive worker agent runs in a cloud environment and handles archives that partners upload. There, a `read` call can load `CLAUDE.md` and `AGENTS.md` files as instructions from the file's directory and its parents, up to the sandbox's working directory. Partners can write those archives, which makes them untrusted input. No setting stops the loading except disabling `read`, so the tool is being removed.

**Where the worker runs.** It runs directly through a deployment, and a coordinator agent lists it in the `predefined_agents` (java, php: `predefinedAgents`; csharp, go: `PredefinedAgents`) list of its `subagents`.

**Tasks**

1. Update the worker agent. This alone affects only new sessions.
2. Point the deployment at the new agent version, since a deployment pins a version.
3. Update the coordinator, which keeps the worker version it pinned. An agent that lists the worker under `workflows` would need the same step.
4. For each existing session that runs the worker itself, wait until it is `idle` and update that session's tools.
5. For each existing multiagent session that runs the coordinator, start a new session after the agent updates.

**Reviewer question: why can't step 4 cover the coordinator's sessions?** A session tools update leaves the enabled tools and permission policies of the other agents unchanged, and removing `read` from the worker is a change to an enabled tool. What does spread is narrower. New `allowed_domains` and `blocked_domains` lists on the web tools of the agent the session runs apply to every other agent, from each agent's next turn.